An owner who tries to enable Claude for learners in Claude Academy and sees "Your organization's policy doesn't allow changing this setting." is looking at a locked toggle. The lock appears in organizations with a HIPAA-ready configuration, where the Claude in Academy setting isn't available. Access to Claude Academy remains: people in such an organization are able to sign in and view its courses.